**We started with `query` and `fetch_item`. Now there's a database and a file store, and even we mix up which tool hits what. How should we rename them?**

Put the resource at the front of each name. When custom tools in Claude Managed Agents (beta) span multiple services or resources, a prefix such as `db_` or `storage_` gives you names like `db_query` and `storage_read`. This namespacing keeps tool selection unambiguous for Claude as the library grows.

Two prefixes are off limits: a new custom tool name can't start with `mcp__` or `ant__`. It also can't match a built-in tool's name, so plain `read` is rejected while `storage_read` is fine. Breaking the naming rule returns a 400 error.